**The three key elements of an example in a Claude prompt**

An example in a prompt for Claude has three key elements. First comes a clear introduction, such as "Here is a example input with an ideal response". Second are XML tags that give the example structure, such as `<sample_input>` and `<ideal_output>`. Third is the concrete example itself, which demonstrates the behavior you want.

```
Here is a example input with an ideal response
<sample_input>
Oh yeah, I really needed a flight delay tonight! Excellent!
</sample_input>
<ideal_output>
Negative
</ideal_output>
```